**Q: How does the claude-quickstarts Daytona webhook cope with retried deliveries, especially if I run several workers?**

In the anthropics/claude-quickstarts Daytona demo, `daytona_webhook.py` deduplicates deliveries on the event ID, in the memory of its own process. It tracks "handled" and "in flight" separately. A retry that arrives while the queue is still being drained gets a 503, and the retry of a delivery that raised an error is processed from scratch.

With several workers, a retry may land on a different one, which has its own memory. Nothing depends on the deduplication, though, for two reasons: claiming a work item is atomic on the server, and a session's sandbox is get-or-create.